# A pairing session: watching a subagent write in Claude Managed Agents

Two engineers were building a monitor for a Claude Managed Agents session (beta header `managed-agents-2026-04-01`).

**Noor:** The panel sits empty, and then a whole paragraph lands at once. Is the connection lagging?

**Teo:** No, that is the default. Response text arrives as buffered `agent.message` events, and each one is sent only when the model request behind it has completed. Event deltas give us the text piece by piece during generation, as a live preview.

**Noor:** Is that a setting on the session?

**Teo:** It is chosen per stream connection. We add `event_deltas[]` to the query string and repeat it for each type we want. Only `agent.message` and `agent.thinking` are accepted. Another value gets a 400, and so does a request with over 100 values.

**Noor:** I added it to `GET /v1/sessions/{session_id}/events/stream`, but this panel follows a subagent.

**Teo:** A subagent's previews come on its own thread stream, which takes the same parameter:

```text
GET /v1/sessions/{session_id}/threads/{thread_id}/stream?event_deltas%5B%5D=agent.message&event_deltas%5B%5D=agent.thinking
```

**Noor:** Why `%5B%5D`?

**Teo:** Those are the brackets, percent-encoded. A shell reads `[]` as a glob pattern, so whenever we build the request in a shell we put the URL in quotes. Encoding the brackets works too.

**Noor:** With `agent.thinking` on, can the panel print the reasoning?

**Teo:** It can't. We get one `event_start` saying that a thinking block has begun, and no `event_delta` events after it. The buffered `agent.thinking` event that ends the preview only signals progress and holds no thinking content. An indicator is all we can show.